**Can Claude write Cloudinary URLs for me? I always get the transformation syntax wrong.**

It can with the Cloudinary plugin for Claude, which includes a transformations skill for this job. You describe the change you want in natural language, and the skill builds the Cloudinary delivery URL that applies it. The skill also validates those URLs, so it both constructs them and checks them. A request such as "Generate a transformation URL that crops to 400x300 with face detection and auto quality" is one of the examples in the plugin's listing on claude.com.